**Q: Can someone paste a working curl command for pulling an RBAC role's permissions? I'm unsure how to pass my key.**

Here is the call to the Claude API's List RBAC Role Permissions endpoint, which is in beta and open only to Claude Enterprise organizations:

```bash
curl https://api.anthropic.com/v1/organizations/rbac_roles/$RBAC_ROLE_ID/permissions \
    -H 'anthropic-version: 2026-10-21' \
    -H "Authorization: Bearer $ANTHROPIC_API_KEY"
```

Set `RBAC_ROLE_ID` to the ID of the role you want to inspect and `ANTHROPIC_API_KEY` to your key. The key travels as a Bearer token in the `Authorization` header. The `anthropic-version` header, shown with the value `2026-10-21`, is optional for this endpoint.